**`ANTHROPIC_DEFAULT_HAIKU_MODEL` and background functionality in Claude Code**

`ANTHROPIC_DEFAULT_HAIKU_MODEL` has two jobs in Claude Code. It sets the model ID that the `haiku` alias resolves to, and Claude Code also uses that model for background functionality. A second environment variable, `ANTHROPIC_SMALL_FAST_MODEL`, names the Haiku-class model for background tasks, but it is deprecated. The example sets the variable that is not deprecated, with a placeholder in place of a real ID.

```bash
export ANTHROPIC_DEFAULT_HAIKU_MODEL="your-haiku-model-id"
claude
```